**Questions and answers: cash flows before a sell is drafted**

These answers describe Step 4, Rebalance Prep, of the portfolio-rebalance-review skill in Anthropic's Claude for Financial Advisors plugin.

*Does any drift from target lead to a trade?*
No. The skill says drift within bands is fine and that tax costs can exceed the benefit of rebalancing. Where the call is close, Claude shows the breakeven.

*What is checked before a sell appears in the plan?*
Claude looks at pending cash flows first: contributions, withdrawals and required minimum distributions (RMDs).

*How are IRA sells handled?*
RMD status is checked before one enters the plan, so that the draft does not cause a distribution shortfall. When a sale is needed, Claude prefers an already-required RMD as its funding source over an unrelated one.

*Is all the cash in an account available to deploy?*
Not necessarily. Households with private funds may have committed capital that has not yet been called. If a connected system has a tool for upcoming private-fund capital activity, Claude calls it before treating cash balances as available and nets the committed-but-uncalled obligations out of deployable cash. A near-term call is surfaced as a flag or context line next to the cash figures it affects, not silently absorbed into the plan.

*What if nothing answers for capital calls?*
That covers having no such tool, a tool that errors or refuses, and working from an uploaded export. Claude notes the gap once if the household holds private funds, and does not guess. Whether or not the household holds them, no account's cash is read as a likely call reserve, and Step 2's cash-drag flag stands as written.